**Q: When I list our Claude Tag Slack workspaces, can I see the settings that are really in effect in each one? And my understanding is that the call errors out if part of the settings can't be read. Correct?**

Yes on both counts. Add `include_inherited=true` to the List Slack Workspaces endpoint, a beta organization endpoint of the Claude API, and each workspace's `settings` field holds what applies in that workspace.

```
GET /v1/organizations/claude_tag/slack_workspaces?include_inherited=true
```

If a settings level could not be read, the request fails with a 503 status. The endpoint does not resolve the values against the unreadable level.